Marco runs a tutoring agent built on Claude for a language school. Short sessions are small, but some students chat for an hour, and he notices that the requests get bigger as the session goes on, even though each student message is only a line or two.

The growth comes from the conversation itself. Every turn adds more tokens to Claude's context window, the limited space that holds what a request gives Claude. An agent whose conversations keep getting longer therefore moves toward the context window limit. An app that sends more and more files moves toward the same limit by a different route.

Marco's case matches the Claude Academy course on giving Claude the right context, which teaches how to keep an agent going through many turns without running out of room. Its agent lessons assume knowledge of tool calls and the agent loop.